Lucia built a support-ticket triage service on the Agent SDK in TypeScript. When she pointed it at Opus 5.5, calls failed with a 400 reading `"thinking.type.enabled" is not supported for this model`, and she was about to run `claude update`.

In the Agent SDK, the remedy is to upgrade the SDK package instead. The error signals a version older than the minimum for the selected model, one that sends a thinking configuration the model no longer accepts. The TypeScript SDK minimums are:

- Opus 4.8 needs v0.3.154 or later.
- Sonnet 5 needs v0.3.197 or later.
- Opus 5 needs v0.3.219 or later.
- Opus 5.5 needs v0.3.280 or later.
- Sonnet 5.5 needs v0.3.284 or later.

Lucia therefore needs TypeScript SDK v0.3.280 or later. A developer using Opus 4.8 from Python needs Python SDK v0.2.88 or later.